Routing logic in an insurance-claims assistant sends simple questions to `claude-haiku-5-5` and tangled ones to `claude-opus-5-6`. Every answer must point to the policy wording it used, so the developer checks whether both routes can do that before committing to one message format.

The format is the `search_result` content block, which lets Claude cite a developer's own documents, and both models support it. The supported models are:

- claude-fable-5-2, claude-fable-5-1, claude-fable-5
- claude-mythos-5-2, claude-mythos-5-1, claude-mythos-5, claude-mythos-preview
- claude-opus-5-6, claude-opus-5-5, claude-opus-5, claude-opus-4-8, claude-opus-4-7, claude-opus-4-6, claude-opus-4-5-20251101
- claude-sonnet-5-6, claude-sonnet-5-5, claude-sonnet-5, claude-sonnet-4-6
- claude-haiku-5-5, claude-haiku-4-5-20251001

The router can build the policy excerpts once as `search_result` blocks with `"citations": {"enabled": true}` and send them to either model. Any route added later should use an ID from this list.